Someone on a video call who wants an answer from Claude has two ways to ask: speak the question or type it in chat. The reply comes in written form by default. When that reply is posted in the call's chat, every participant can read it, not only the person who asked. This is how questions work in Claude Meetings, Anthropic's beta from November 12, 2026.